**Getting a 400 with `thread_fingerprint_mismatch` from the Claude API after switching models halfway through a conversation. What does it mean?**

You changed a fixed field of a message thread. Message threads (beta) store a conversation on the server, and certain fields, `model` and `thinking` among them, must keep the values from the create request on every continue request. When a continue request carries a different value, the API answers with a 400 error and the code `thread_fingerprint_mismatch`.

Read the error message first, because it names the fields that differ. If the difference was accidental, restore the original values. If you really want another model, for instance moving from `claude-sonnet-5-6` to `claude-opus-5-6`, send the full conversation in a new create request with the new value.